128 characters is the longest name Claude Desktop takes for a plugin or a plugin marketplace. The first character has to be a letter or digit, and the whole name is limited to letters, digits, `.`, `_`, and `-`. When a name falls outside these limits, running `claude plugin validate` in Claude Code produces a warning that the marketplace name or plugin name `is not accepted by Claude Desktop`, and the owner should rename it.